Halfway through a dependency cleanup, Claude tells Aisha that one of its commands was refused and offers no detail. Her team runs a check before tool calls, and she can't tell whether the check rejected the command or simply broke.

Aisha is working in Code Mode, an experimental Claude Code feature, off by default, in which Claude makes tool calls from JavaScript that it writes. Her first step is to ask Claude for the error text of the refused call. Two errors point to the same cause:

* `the hook did not finish`
* `the hook failed`

Both mean that her `PreToolUse` hook gave no decision on the call. The first shows up when the hook timed out or an agent hook ended without deciding. The second shows up when the hook failed on a call from code, for example because it couldn't start. Knowing which one appeared tells her which fix applies.